The Final Step of the quality checklist in the pitch-deck skill, published in Anthropic's anthropics/financial-services repository for populating investment banking templates, is a recommendation to the user. Claude is told to advise validating the deck in Microsoft PowerPoint before distribution. The reason is that the skill validates files with LibreOffice, which may render the presentation differently from PowerPoint.